Claude Science, Anthropic's beta research product, shows proteins, alignments, genomic tracks, chemical structures and PDFs in their native form, with no extra installation required. Results can be written up alongside the analysis that produced them, using rendered Markdown and LaTeX previews. A user can also annotate a figure to ask a question or request edits, and the agent then reads the code that produced the figure and edits it directly.